The `first-run` skill, which guides new users of the computer-use-best-practices demo in Anthropic's claude-quickstarts repository, includes a shell command that confirms `.env` exists and the API key is set, without ever printing the key:

```bash
[ -f .env ] && grep -q '^ANTHROPIC_API_KEY=.' .env && echo 'API key: set' || echo 'API key: missing'
```

The output is either `API key: set` or `API key: missing`, and the value of `ANTHROPIC_API_KEY` is not shown in either case.